Doctors who cannot find blood were the problem that Sumeet Doshi set out to address after seeing the crisis. He worked completely solo, and his build partner on the project was Claude. What he shipped was a mobile app, which the description of his Code with Claude session reported to be in active pilot with doctors. The app is named HaemoLink.